**Someone told me every Anthropic tracing partner is a closed, proprietary product. True?**

No. Three partners for Claude OpenTelemetry traces are described as open or open source, each in slightly different terms. Langfuse is an open-source platform for agent observability and evaluation. Elastic is observability built on open source. Grafana Cloud is a fully managed open observability platform.

Of the three, Langfuse is the one whose description names agents and evaluation, and Grafana Cloud is the one described as fully managed. The underlying standard is vendor-neutral too: Claude traces use OpenTelemetry and can be sent to any platform that accepts the OpenTelemetry Protocol (OTLP), including tools outside Anthropic's partner list.